**I turned on Bedrock for Claude Code and set no model variables. It defaults to Sonnet, right?**

Not for the primary model. With no pinning variables set, Claude Code on Amazon Bedrock uses Opus 5.6, for example `us.anthropic.claude-opus-5-6` in a `us-*` region on the Invoke API. One exception: on the Invoke API, your region can keep you on an older model version.

Review Claude Opus 5.6's data retention requirements on Bedrock before you deploy. Unless Anthropic or AWS has confirmed that your account can use it with zero data retention, it runs only in a data retention mode that retains prompts and responses. If retention is turned off and your account lacks that confirmation, Bedrock rejects requests to this model.